Most of the fields looked fine, so the developer of a restaurant reservation system considered salvaging them. Claude had been asked for output in a fixed structure, one reply didn't fit that structure, and the reply also contained a call to the system's table-booking tool.

The Claude Messages API flags this situation in `stop_reason`, the field on every successful response that explains why generation stopped. The value `schema_enforcement_failed` appears in rare cases, when the output doesn't match your schema. The handling has two parts: discard the response, and don't run its tool calls. That rules out both keeping the plausible fields and making the booking.

In Python, the check goes ahead of any code that executes tools:

```python
def usable(response):
    if response.stop_reason == "schema_enforcement_failed":
        return False  # Discard the response; run none of its tool calls
    return True
```